A QA engineer returns from lunch to a session in which many helpers have run. A single cost figure would not tell her enough. She wants to see each one separately, in plain text that she can read from top to bottom.

The Abo Fles plugin, listed in the Claude marketplace, offers this through `/history`.

```
/history
```

The command prints one line per agent of the current session. Each line carries the time, the side (the agent's role, such as Analyse or Verify), the status, the confidence, the model and effort, the tokens, the dollars and the amount saved. A totals line comes with them. The output is the text version of the Agents card in the plugin's pane, so she gets the card's information as lines of text.